The events team wants Claude to read their shared calendar from Slack. Their IT lead, Marguerite, already gave Claude a Google Cloud identity, so she keeps granting it broader roles, yet every calendar request still fails with 403.

More roles won't help. That identity is a federated connection, set up through Claude Tag's federated agent access, and its token exchange always requests the `https://www.googleapis.com/auth/cloud-platform` scope. Google APIs that need an OAuth scope of their own, such as the Google Drive, Calendar, and Gmail APIs, answer 403 for insufficient scopes whatever IAM allows, so a federated connection can't reach them.

Marguerite has to connect Calendar another way, choosing between OAuth and a service account. If the team's channel gets both that new connection and the federated connection, she keeps the two from covering the same host.